A conference organizer is drafting a panel question: when AI agents finally start writing useful code inside a company, is the credit due to better tools or to better models? She looks for a practitioner with a firm view. Rodrigue Schäfer, Vice President of Platform at Delivery Hero, gave one in a Claude customer case study. "The tooling itself wasn't the main driver of the success of agentic engineering," he said. "The main driver was the new models that were substantially better in terms of quality." Agentic engineering here means software development carried out by AI agents. Schäfer's view matches Delivery Hero's setup, which gives engineers across the organization access to the same models through Google Cloud without locking them into a single tool. It is his assessment of Delivery Hero's own experience, and the organizer should attribute it to him.